What guarantees disappear from `partial_json` once a tool has `eager_input_streaming: true`?

Validation and coercion. Normally the Claude API buffers each tool-input parameter and validates it before sending any `input_json_delta` event. With `eager_input_streaming: true` that buffering is gone, so the API neither validates nor coerces the parameter. The `partial_json` fragments that you accumulate can then be broken in two ways: the response may hit `max_tokens` and be cut off in the middle of a parameter, or the model may have emitted invalid JSON. Your client has to catch both, by validating against the tool's schema and running tools only when `stop_reason` is `tool_use`.

One exception: on Claude Opus 5.6 and Claude Sonnet 5.6, a tool that also sets `strict: true` is still checked, and its input can arrive all at once at the end.